**Q: A colleague told me NVIDIA OpenShell can run on an Apple silicon Mac as well as on Linux, if Docker Desktop is set up a certain way. Is that true?**

Your colleague is right, according to the README of the OpenShell demo in anthropics/claude-quickstarts. On Apple silicon Macs, OpenShell runs through Docker Desktop, with host networking turned on and Enhanced Container Isolation turned off. On Linux, it needs version 6.2 or later with Landlock enabled. Landlock is the kernel feature that enforces a policy's file paths. NVIDIA's support matrix at `https://docs.nvidia.com/openshell/latest/about/support-matrix` lists the versions.